How can a QA analyst be sure that tonight's automated review really remembers last night's? Bram wants something he can test in code, not just a reply that sounds familiar with earlier findings.

The Scheduled Repository Reviewer recipe of the Claude Agent SDK cookbook, in anthropics/claude-cookbooks, solves this in two parts. The first is a resumable session: the code captures `session_id` from `ResultMessage`, persists it between invocations, and passes `resume` on the next run.

The second part makes the continuity checkable. The follow-up run's `output_format` schema requires the reply to echo the previous review's id and finding ids. Because those values arrive in schema-validated fields, the resume link becomes a field that can be asserted on. Bram can compare the echoed ids with those from the earlier review. The notebook is `scheduled_repository_reviewer/scheduled_repository_reviewer.ipynb`.